Two backup drives at a sports-analytics company hold the same exported Claude chat record, and the copies differ by a few bytes. Nobody can say which job wrote which copy, or which one is untouched. The export script saved only the record bodies.

The records came from the Compliance API on Claude Platform, and an archive built from it needs provenance metadata to support chain of custody, meaning a traceable history for each record. Store four things with every exported record:

- the source endpoint, such as `/v1/compliance/activities`
- the query parameters, such as `limit=5000` and the `before_id` cursor
- the run timestamp
- a content hash of the record itself

With those saved, the developer can rehash both copies and see which one matches. The endpoint, parameters and timestamp show which request produced it.